# How to run the single-loop version of the Tamberwick Home support agent

Anthropic's `single-agent-loop-kit` repository on GitHub includes a runnable example in `examples/support-desk`, the support agent of a made-up appliance retailer called Tamberwick Home. The starting system in `app/` is a router in front of six specialist subagents. The folder `single_loop/` holds the same agent after the whole migration plan has been carried out, with one loop, one skill, eight tools, one subagent called as a tool, and one handoff. The example's runbook shows how to measure the two versions against the same eval.

**1. Record a baseline.** From the `examples/support-desk` folder, run the original system with two repetitions. Skip this command if you already ran the baseline earlier in the runbook.

```bash
python3 evals/run_eval.py --variant baseline --reps 2
```

**2. Run the end state.** Pass `--app single_loop`, name the variant `single`, and keep the same number of repetitions.

```bash
python3 evals/run_eval.py --variant single --app single_loop --reps 2
```

**3. Compare the two variants.** The comparison script takes the folder `.claude/hillclimb/support-desk` followed by the two variant names.

```bash
python3 ../../skill/scripts/compare.py .claude/hillclimb/support-desk baseline single
```

**4. Optionally, see the cost per task.** Add `--price-in` and `--price-out`, each given in dollars per million tokens for the model you are using.

Live runs spend real tokens. According to the runbook, one pass over the eval's nineteen tasks is around a hundred model calls, and the three diagnostics tasks that reach the 900-line device log are the expensive ones. Live runs also need the Anthropic SDK installed, a credential it can find, and `KIT_MODEL` set to the Claude model id you use.